In Windows PowerShell, typing `curl` calls `Invoke-WebRequest`, because `curl` is an alias there. This matters when installing Claude Code: the macOS/Linux command has the form `curl -fsSL ... | bash`, and `Invoke-WebRequest` won't accept `-fsSL`. PowerShell users should install with `irm https://claude.ai/install.ps1 | iex` instead. Anyone who tries the macOS/Linux line in Windows PowerShell can recognize the mistake by the error it returns, `A parameter cannot be found that matches parameter name 'fsSL'`.